# Worked example: reordering an Android Video SDK startup plan

A developer drafts the startup of an Android app built on the Zoom Video SDK and checks it against the Android Lifecycle Workflow in the Zoom plugin for Claude, a partner-built plugin in Anthropic's `knowledge-work-plugins` repository on GitHub. The draft plan reads:

1. Initialize the SDK.
2. Start the camera and microphone.
3. Ask the backend for a token.
4. Join with the session name and the token.

Three things in this draft depart from the plugin's workflow.

The token request comes too late. In the Zoom plugin's sequence it is the first step: the app asks its backend for the token using the app's auth context, ahead of SDK initialization and ahead of any join. It moves to the top of the plan.

The join is missing an input. The workflow lists three: the session name/topic, a display name, and the token. The draft passes only two of them, so a display name has to be added.

Local media starts too early. The plugin says that the local camera and microphone should start only after a successful join, and the draft starts them before a join has even been attempted. This step moves to the end and becomes conditional on the join succeeding.

The corrected plan reads:

1. Request the token from the backend with the app's auth context.
2. Initialize the SDK and register core listeners.
3. Join with the session name/topic, display name and token.
4. Once the join has succeeded, start the local camera and microphone.

The revised order matches the first four steps of the Zoom plugin's operational sequence for Android.